Introhive is a plugin listed in the Claude marketplace on claude.com. Its listing carries the tagline "Power your AI with firm-wide relationship intelligence." The entry describes the Introhive MCP Server, a product built for professional services firms, and includes an "Add to Claude" link. The relationship intelligence in the tagline refers to what the listing calls a firm's collective relationship network, which the server makes available to Claude.